A UI that marks guidance as received once the consultation thread shuts down can be wrong in Claude Managed Agents (beta; advisors aren't on Amazon Bedrock). The advisor thread's `session.thread_status_idle` and `session.thread_status_terminated` events can both show up before the advice does. Searching for `advisor_tool_result` blocks won't help either, because those come from the Messages API advisor tool. The signal that the advisor model's guidance has reached the primary thread is the `agent.thread_message_received` event.